A head of design operations has to pick one model to coordinate her team's creative software, and she worries that reviewers will favor whichever brand they already like.

Magnific, the AI creative platform from Málaga, faced a similar choice for the center of Magnific Agent and settled it with blind testing. The company is multi-model by design, so it tested frontier and open models side by side.

The method has three parts. The set of creative tasks is fixed. Human evaluators score the results blind. The comparison covers Magnific's agent running on different models as well as other creative agents on the market. Magnific was looking for a model that could reason and call tools reliably across a long session while respecting enterprise brand constraints, and the Claude-powered agent came out ahead in those evaluations.